# Code review: adding Claude Code guidance to a web repository

**Change under review:** the author appended three things to the repository's CLAUDE.md file: a rule to always use TypeScript's strict mode, a pull request review checklist, and the company's fonts and colors.

**Comment 1, on the strict mode rule.** Keep this where it is. Claude Code loads CLAUDE.md into every conversation, so it is the correct home for an instruction that must always hold.

**Comment 2, on the review checklist.** Please move this into a skill, which is a `SKILL.md` file that Claude Code loads on demand when a request matches it. The file begins with YAML frontmatter enclosed by `---` lines:

```yaml
---
name: pr-review
description: Reviews pull requests for code quality. Use when reviewing PRs or checking code changes.
---
```

Paste the checklist below that block, since the space under the frontmatter is where a skill's actual instructions go.

**Comment 3, on fonts and colors.** Brand guidelines, preferred fonts, and web design colors are team standards, and project skills are the place for those. Give them a skill of their own.

**Comment 4, on location.** Both new skills should sit in `.claude/skills` within the repository's root directory. Commit them to version control together with the code. Everyone who clones the repo then receives them automatically, and the whole team works from the same instructions.

**Verdict:** changes requested. CLAUDE.md retains the strict mode rule, and the checklist and brand material become project skills.